Elena, a product designer who codes, has the same service connected twice: once through a plugin she installed and once as a claude.ai connector. In her terminal session, Claude Code uses the plugin's version. In VS Code, it uses the connector. She wants to know which rule produces that.

Both are MCP servers, the connections that give Claude Code access to outside tools. For duplicates, Claude Code connects once, picking the definition by this order, highest first:

1. Local scope
2. Project scope
3. User scope
4. Plugin-provided servers
5. claude.ai connectors

One exception explains what Elena sees. In `claude -p`, Agent SDK, and VS Code sessions, claude.ai connectors rank above plugin-provided servers. If she wants one definition to win in both places, she can add the server at local, project, or user scope, which rank above plugins and connectors.